Code that looks up Claude models, submits asynchronous batches, counts tokens, caches prompts or sends PDFs for analysis has not needed a beta header since December 17, 2024. On that date, Anthropic dropped the header requirement for five Claude API features together: PDF support, prompt caching, the Token counting API, the Message Batches API and the Models API.